**I spent a while tuning my Agent Battle system prompt. Am I right that `/cwc-fix` is supposed to leave it alone?**

Correct. The `cwc-fix` command in anthropics/cwc-workshops instructs Claude not to touch `AGENT["system"]` or any other config that the participant has edited. Its stated reason is that the problem being fixed lies in the infrastructure and not in the participant's agent. The same list of prohibitions also covers your credentials: Claude is told never to echo the value of your `ANTHROPIC_API_KEY` into the chat.